**`multiagent_20261001` must be on both sides for a merge**

`multiagent_20261001` is the `multiagent` type that allows partial updates to an agent in Claude Managed Agents (beta), where `multiagent` is the field that lets an agent hand work to other agents. Merging requires a match: the block already stored and the block in the update both need this type. Given that, a setting missing from the update retains its stored value, whether it belongs at the top level of the block or is nested in `subagents` or `workflows`. If either side uses `coordinator`, the block is replaced whole.